After enabling automatic retries on a second model, the builder of a crossword clue generator removed the error handler, reasoning that every call would now end in an answer or a refusal. One evening an unhandled server error crashed the job. Server-side fallback on the Claude API (beta header `server-side-fallback-2026-07-01`) reacts to refusals, and it doesn't hide every failure. Once the fallback model's attempt has started, a server error is returned to the caller exactly as it would be on a direct request to a model.

This differs from a fallback model that is rate limited or overloaded. Its 429 or 529 error isn't returned, and the caller gets the previous model's refusal instead. The generator needs both branches: its ordinary server error handling restored, plus a check for a `stop_reason` of `refusal`.